**Paid, but the Claude API invoice is still past due**

An organization sends money for its Claude API invoice and finds the invoice still showing as past due. One explanation is a shortfall: when the amount received is a few cents below the invoice amount, the payment isn't applied, and the status holds until the rest comes in. This is the exact-match requirement that applies to organizations paying by bank transfer.